**`--forward-subagent-text` and `CLAUDE_CODE_FORWARD_SUBAGENT_TEXT`**

`--forward-subagent-text` is a Claude Code CLI flag, and `CLAUDE_CODE_FORWARD_SUBAGENT_TEXT` is an environment variable that can be used in its place. Either one expands what `claude -p --output-format stream-json` emits for a subagent run: besides the default `tool_use` and `tool_result` blocks, the run's text and thinking blocks are included. With those blocks, a consumer can reconstruct each run's transcript. For a forked skill Claude starts with the Skill tool from the main conversation, text and thinking blocks require v2.1.265 or later.